**`POST /v1/organizations/external_storage`: field and credential to get right**

`POST /v1/organizations/external_storage` registers a customer's bucket for Enterprise Frontier Safeguards (EFS) on Claude Platform, and it belongs to the same set of Admin API calls used for customer-owned storage. For a customer's bucket, set `user_profile_id` to the customer's user profile ID in this request, since the value can't be added later. Authenticate with the credential meant for storage requests. The credential that you use for customer onboarding calls is the wrong one here.